**"Remove now, re-add later" doesn't work for session budgets**

Lifting the spend limit temporarily and restoring it afterward is impossible on a Claude Managed Agents (beta) session: once removed, no new budget can be attached to it. Anyone who still wants a ceiling should move the existing one to a value above what the session has consumed. This Python call sets it to $5, written as 500 cents:

```python
client.beta.sessions.update(
    session.id,
    budget={"type": "limit", "max_list_cost": {"amount": "500", "currency": "USD"}},
)
```

The operation is a budget change through `client.beta.sessions.update`.